What makes a feature count as security-relevant when auditing dangerous combinations of config-file and CLI options? The answer rests on code: the feature is in scope "because its enforcement point is, not because an option's name sounds like security." An enforcement point is a place in the code where a check really executes, and the recorded list of those places sets the boundary for the whole analysis. This rule belongs to step 2 of the configuration interaction audit, stage 3 of the attack-surface-analysis pipeline in the Claude Security plugin for Claude Code.